**GitHub access in Claude Managed Agents: GA or beta? Which header, which platforms?**

It is in beta. The beta header is `managed-agents-2026-04-01`, the header for Claude Managed Agents. Mounting GitHub repositories into a session and connecting an agent to the GitHub MCP server are offered on three platforms, with beta status on each one:

- Claude API
- Claude Platform on AWS
- Claude Models on Google Cloud (Anthropic managed)

In the Python SDK, the relevant calls sit under the `beta` namespace: `client.beta.agents.create` defines the agent and `client.beta.sessions.create` starts the session that mounts the repository.